Sofia, an engineering manager, has already connected Sentry and Linear to Claude by creating accounts and pasting their credentials into a form. Her repositories are on GitHub, so she starts preparing a credential for that too and then looks for a matching connection guide without success.

GitHub works differently in Claude Tag. It is managed through the Claude GitHub App rather than a credential, so Sofia has nothing to paste into a connect form. The instructions she needs are under Configure GitHub access, separate from the per-service guides that cover credential-based connectors.

A sister team at her company keeps its code in GitLab, and that case follows the usual pattern. GitLab has its own guide, Connect GitLab, which covers the dedicated account to create, the credential to enter, and the URL to allow.